Placeholders where custom skill and plugin names should be, hidden custom connector names, and no chat usage in skill and connector analytics all point to a Claude Enterprise organization running with customer-managed encryption keys (CMEK). The excluded chat includes chat in the unified Claude experience (chat plus Cowork). Admins see this in the claude.ai dashboard and through the Claude Enterprise Analytics API alike. No organization setting restores Claude smart reports or the beta Claude Code contribution metrics from GitHub under CMEK.